**Telemetry export variables in the Claude Code `env` block**

The `env` block is the key in a Claude Code settings file that holds environment variables. A telemetry export variable placed there doesn't take effect when the file is project settings (`.claude/settings.json`) or local settings (`.claude/settings.local.json`). The exception is a few off values, which do apply from those files.